Within the Google Ads and Meta Ads Skills plugin by PaidSync.ai, ad-waste-finder is the skill that finds where ad money is wasted and ranks the findings in dollars. According to the Claude marketplace listing, it works from search terms exports out of Google Ads or Microsoft Advertising and from ads exports out of Meta or LinkedIn. One example question given for it is "where am I wasting money".